**Latency, tokens, and IDs for every agent turn**

To see latency, tokens, and IDs for agents built on the Claude Platform, a developer can have the activity delivered to an observability tool as standard OpenTelemetry traces. The delivery covers each agent turn, each model call, and each tool use. What switches it on is a destination added in the Claude Console, a step that Anthropic described when it announced the public beta on October 14, 2026.